A recruiting assistant on `claude-opus-5-6` starts a batch scoring of applications that runs for minutes. The application tells Claude that the job is underway and expects it to pause. Instead, Claude calls the calendar tool to find interview slots, and the code has no branch for that.

This is one of the expected responses with async tools on the Claude Messages API. After a `tool_result` with `status: "running"`, Claude may have other work, and then it calls other tools instead of the wait tool (`wait`). The application answers those calls as usual. Once the slow tool finishes, its result goes in the next message that the application sends.

Here scoring (`toolu_01`) finished while the calendar call (`toolu_02`) was being handled:

```json
{ "role": "user", "content": [
  { "type": "tool_result", "tool_use_id": "toolu_02", "content": "Tuesday 10:00 is free." },
  { "type": "tool_result", "tool_use_id": "toolu_01", "content": "Scoring done: 14 shortlisted." }
] }
```